**Q: I converted one subagent into a tool and its own tasks look good. Could I have broken something elsewhere without noticing?**

Possibly, so step 4 of the skill in Anthropic's single-agent-loop-kit reads the neighbours' tasks too. Tasks that chain the subagent with others (it runs, then another agent uses what it found) show whether the structured result helps or loses detail the old free-text summary carried. In tasks that never used the subagent, the main agent should not start calling the tool where it did not delegate before; "Paths that changed" in the `compare.py` comparison shows whether any of them takes a different route. Check the main agent's input tokens per call as well: a longer prompt and one more tool definition are paid on every call of every task.